**Connection fields in the Amazon Redshift Data API**

The connection fields tell an Amazon Redshift Data API action where and how to connect. Any action that connects to the database accepts exactly one target and one auth method, and `Database`, the database to connect through, is required. `ClusterIdentifier` targets a provisioned cluster and is paired with `DbUser` or `SecretArn`. `WorkgroupName` targets Serverless, where auth is IAM and `SecretArn` is an optional pairing. The redshift-api skill in Anthropic's claude-tag-plugins repository shows a provisioned example using these fields:

```json
{"ClusterIdentifier": "my-cluster", "Database": "dev", "DbUser": "me"}
```